In Claude for Financial Advisors, Anthropic's plugin for Claude Cowork, three guardrails are enforced by the model following them and not by the runtime. The first is advisor approval before any write. The second is that connector-reading subagents, which read from connected third-party systems, never call a connector's write or send tools. The third is that arithmetic is done in a shell that never sees document text.